**Briefing: the files inside the instrument-data-to-allotrope skill**

Anthropic's knowledge-work-plugins repository includes, in its bio-research plugin, a skill named instrument-data-to-allotrope. It converts lab instrument files into Allotrope Simple Model (ASM) JSON or a flattened 2D CSV. Next to `SKILL.md`, it keeps code in `scripts/` and guidance in `references/`.

**Four scripts**

| Script | Role |
|---|---|
| `convert_to_asm.py` | Main conversion script |
| `flatten_asm.py` | Converts ASM to a 2D CSV |
| `export_parser.py` | Generates standalone parser code |
| `validate_asm.py` | Validates ASM output quality |

**Reference documents**

The file `supported_instruments.md` gives the full instrument list along with the Vendor enums, the vendor names used by the allotropy parsing library. For ASM structure there is `asm_schema_overview.md`, which also holds the schema URLs for validating output with `jsonschema` when Allotrope schemas are available. Questions about where a given type of field belongs go to `field_classification_guide.md`, and `flattening_guide.md` explains how flattening works.

**The export script in use**

A scientist who needs to hand parser code to a data engineer can get a standalone Python script from `export_parser.py`:

```
python scripts/export_parser.py --input "data.csv" --vendor "VI_CELL_BLU" --output "parser_script.py"
```

The three flags give the instrument data file, the vendor and the name of the script to write. By the skill's own description, the exported script has no external dependencies beyond pandas/allotropy, includes inline documentation, can run in Jupyter notebooks and is production-ready for data pipelines.